Ping Identity SSO for Claude has two prerequisites that concern the organization itself. First, the organization must be on a Claude Team plan or Enterprise plan, or be a Console organization that has a parent organization. Second, its domain must be verified in Claude's Identity and access settings. Both conditions apply whether single sign-on runs through PingOne or PingFederate.